**Q: I'm getting a 404 from `/v1/organizations/connector_request_blocks` on the Claude API. I've checked the path three times and it looks right. Was the endpoint removed?**

Check your headers before the path. The List Connector Request Blocks endpoint, which lists the directory connectors that members are blocked from requesting in claude.ai, is part of the beta Connectors API, and every request to it must carry this header:

```
anthropic-beta: ce-connectors-2026-09-16
```

A request without that header returns `404`, exactly as if the endpoint did not exist, so a missing header looks identical to a wrong URL. Add the header and retry. Keep in mind too that the Connectors API is available to Claude Enterprise organizations only.